**Q: How can I tell why a Claude Code session was allowed to use an agent proxy profile when a token was minted?**

Look at `grant_source` on the Compliance API's `ccr_agent_proxy_anthropic_oidc_token_minted` activity. "profile_binding" means a binding of the credential's profile covers the session, such as a binding to its organization or agent. "bundle_attach_rule" means a rule attached the profile to the session's Slack channel. "unspecified" is also a listed value. When both a binding and a rule apply, "profile_binding" is reported.

Only the Claude Tag mint broker's reports, with `issuance_path` of `broker_report`, have this field set. It is absent on other events and on events published before the field existed. Values may be added over time, so handle unknown ones.